To check whether Claude Code loaded a replaced client certificate and key, run the session with debug logging turned on:

```bash
claude --debug
```

By default the output goes to `~/.claude/debug/<session-id>.txt`. Keep one limit in mind while searching: a rotation that Claude Code picked up while applying settings leaves no such entry, so finding nothing is not proof of failure. The entry to search for is `Stale connection — reloaded rotated mTLS client material`.